# Easily confused activity types in the Claude Compliance API

Several types in the `GET /v1/compliance/activities` feed have similar names and different meanings.

**Credential update versus rotation.** A Claude Code agent proxy credential belongs to an agent proxy profile and holds a secret that the proxy injects into requests Claude Code sessions send to approved external services. `ccr_agent_proxy_credential_updated` can reflect only a new display name or new allowed host patterns. It never means the secret changed, because replacing the secret requires a rotation, logged as `ccr_agent_proxy_credential_rotated`.

**Rotation versus deletion.** After a rotation, the credential identifier is new while the name, profile and allowed hosts stay the same, and existing references point to the replacement. After `ccr_agent_proxy_credential_deleted`, the secret is gone and cannot be sent to any host. None of these events, `ccr_agent_proxy_credential_created` included, contains secret material. They carry credential names and settings only.

**Request resolved versus connector request resolved.** An org member's request for a seat upgrade, role upgrade, limit increase, joining the org or an end-user invite is `admin_request_created`. Approval or dismissal of a request for admin action, such as one for the Developer role, is `admin_request_resolved`, which is written even if the decision altered nothing else about the member. An admin's approval or dismissal of pending requests to enable an MCP connector is `admin_connector_request_resolved`.

**Redelegation versus cancellation.** In the Claude Enterprise admin setup checklist, `admin_setup_checklist_step_delegated` assigns a step to a teammate, who may be an organization member or an email address that has not yet joined. A new delegation replaces any earlier one for that step. `admin_setup_checklist_step_delegation_cancelled` records that a step's delegation was cancelled.